**Q: Our Owner sent me an environment secret and told me to "get the self-hosted thing running" by hand. What's the sequence, and do I have to create anything first?**

A: You can skip creation. Manual setup of a Claude Code self-hosted environment (public beta on Team and Enterprise plans), which runs cloud sessions on your organization's own infrastructure, has four steps:

1. Create the environment on claude.ai.
2. Start a runner, the process that executes sessions, from a terminal on the host.
3. Go back to claude.ai and verify that the runner appears.
4. Route a session to the environment.

Since an Owner already created the environment and gave you its secret, begin at step 2. The runner and terminal steps need no claude.ai role.